# Code review: porting an Update Deployment call to Claude Platform on AWS

The change under review moves a curl call for the beta Claude Managed Agents Update Deployment endpoint from `api.anthropic.com` to Claude Platform on AWS. The call sets a cron schedule on a deployment, which is a configured instance of an agent. The author swapped the hostname but left this line from the direct Claude API version:

```bash
-H "Authorization: Bearer $ANTHROPIC_API_KEY"
```

**Comment 1: replace the bearer token.** On Claude Platform on AWS, the request is authenticated by AWS SigV4 signing, not by an Anthropic API key. In curl that takes two options working together: `--aws-sigv4` with the value `aws:amz:$AWS_REGION:aws-external-anthropic`, and `--user` with the access key ID and secret access key joined by a colon.

**Comment 2: pass the session token.** Anthropic's AWS example sends `$AWS_SESSION_TOKEN` in an `x-amz-security-token` header in addition to the signing options. The patch has no such header.

**Comment 3: name the workspace.** That example also identifies the workspace with `anthropic-workspace-id: $ANTHROPIC_AWS_WORKSPACE_ID`, a header that the direct-API example does not send.

**Suggested revision:**

```bash
curl https://aws-external-anthropic.$AWS_REGION.api.aws/v1/deployments/$DEPLOYMENT_ID \
    -H 'Content-Type: application/json' \
    -H 'anthropic-version: 2026-10-21' \
    -H 'anthropic-beta: managed-agents-2026-04-01' \
    --aws-sigv4 "aws:amz:$AWS_REGION:aws-external-anthropic" \
    --user "$AWS_ACCESS_KEY_ID:$AWS_SECRET_ACCESS_KEY" \
    -H "x-amz-security-token: $AWS_SESSION_TOKEN" \
    -H "anthropic-workspace-id: $ANTHROPIC_AWS_WORKSPACE_ID" \
    -d '{"schedule": {"expression": "0 9 * * 1-5", "timezone": "America/Los_Angeles", "type": "cron"}}'
```

The first three headers and the JSON body were already right in the patch and stay as the author wrote them.